# Lab exercise: inspect an App Service token before connecting it to the Claude API

**Goal.** Obtain a Microsoft Entra ID token for an Azure App Service app and check its claims, so that an Anthropic federation rule (the resource that matches those claims under Workload Identity Federation) can be written from real values. The lab assumes that the tenant already has the Claude API audience registration, with client ID `<APP_ID>`, set to issue v2.0 tokens.

**1. Attach an identity.** Open the app in the Azure portal and choose **Identity**. Either turn on **System assigned** or attach a user-assigned identity. The platform exposes a local token endpoint from that point on.

**2. Pick the endpoint.** App Service uses the first row. IMDS, the Azure Instance Metadata Service, is unreachable from those platforms.

| Platform | URL | Header | `api-version` |
| --- | --- | --- | --- |
| App Service, Functions, Container Apps | Value of `IDENTITY_ENDPOINT` | `X-IDENTITY-HEADER` set to the value of `IDENTITY_HEADER` | `2019-08-01` |
| VMs, VM Scale Sets | `http://169.254.169.254/metadata/identity/oauth2/token` | `Metadata: true` | `2018-02-01` |

**3. Name the identity.** With several user-assigned identities, `client_id=<IDENTITY_CLIENT_ID>` selects one, and Azure recommends always sending it. Left out, the request silently uses the system-assigned identity if one is enabled, and that token fails the rule's `oid` match. With no system-assigned identity, the request fails outright once a second user-assigned identity is attached.

**4. Request a token and decode its payload.** Compare it with this v2.0 shape:

```json
{
  "iss": "https://login.microsoftonline.com/<TENANT_ID>/v2.0",
  "sub": "9f8e7d6c-1a2b-3c4d-5e6f-...",
  "aud": "<APP_ID>",
  "oid": "9f8e7d6c-1a2b-3c4d-5e6f-...",
  "tid": "<TENANT_ID>",
  "azp": "<IDENTITY_CLIENT_ID>",
  "ver": "2.0",
  "exp": 1775527120
}
```

**Check.** `sub` and `oid` are identical, and `ver` is `"2.0"`. A `ver` of `1.0` means that the claim names and values differ from this shape.